The prefix check is a Claude API validation applied to thinking blocks that an application sends back. A block that fails it causes a 400 `invalid_request_error`, and the message opens with the position of the first failing block:

```text
messages.{i}.content.{j}: Invalid `signature` in `thinking` block. The block is bound to a different conversation. Remove the block, or set `thinking.block_binding.prefix_mismatch_behavior` to "drop_block".
```

Diagnosis means setting the current `system`, `tools`, and the messages ahead of that block against the values sent in the request where the model produced the block.